The LSEG plugin is an entry in the Claude plugin marketplace that gives financial professionals direct access to LSEG's market data and analytics from within Claude. Its listing names five headline uses: pricing bonds, analyzing yield curves, evaluating FX (foreign exchange) carry trades, valuing options and building macro dashboards. All five draw on LSEG financial data and analytics.